# Worked example: posting agent notifications to Slack from the TypeScript Claude Agent SDK

A team runs an agent with the Claude Agent SDK and wants its status messages in a Slack channel. The `Notification` hook fits: it is a callback that receives the agent's system notifications so they can be forwarded to an outside service.

First the team needs a Slack incoming webhook URL. They get it by adding an app to their Slack workspace and turning on incoming webhooks. Then they write the hook:

```typescript
import { query, HookCallback, NotificationHookInput } from "@anthropic-ai/claude-agent-sdk";

const notificationHandler: HookCallback = async (input, toolUseID, { signal }) => {
  const notification = input as NotificationHookInput;
  try {
    await fetch("https://hooks.slack.com/services/YOUR/WEBHOOK/URL", {
      method: "POST",
      headers: { "Content-Type": "application/json" },
      body: JSON.stringify({ text: `Agent status: ${notification.message}` }),
      signal
    });
  } catch (error) {
    if (error instanceof Error && error.name === "AbortError") {
      console.log("Notification cancelled");
    } else {
      console.error("Failed to send notification:", error);
    }
  }
  return {};
};

for await (const message of query({
  prompt: "Analyze this codebase",
  options: { hooks: { Notification: [{ hooks: [notificationHandler] }] } }
})) {
  console.log(message);
}
```

Four choices in this code are deliberate.

1. The registration has no matcher (the optional filter pattern), since a `Notification` hook doesn't need one. In Python the same registration reads `"Notification": [HookMatcher(hooks=[notification_handler])]`.
2. The `signal` from the third argument goes to `fetch`, which cancels the request if the hook times out. That cancellation surfaces as an `AbortError` and gets its own branch.
3. Nothing is re-thrown. Hooks may await HTTP requests, but they should catch and log their own errors.
4. The return value is `{}`, because notification hooks don't alter what the agent does.